Text written by an agent could close an unrelated issue: `Closes #12` would do it, and so would `Fix the crash` with `BILLING-7` a few words later. In the Sentry autofix quickstart for Claude Managed Agents, the host server checks for this by reading the text the way the parsers of Sentry and GitHub read it. It defuses such a pull request title or body and turns away a branch whose commit messages have that effect. The server's config and the webhook supply the repository, base branch and `Fixes` line. The host can do this because it answers the custom tool `open_pull_request` itself, with its own GitHub token.